**I went looking for `ConsoleSpanExporter` inside the `anthropic` Python package. Isn't the tracing code bundled there?**

In the console-tracing setup for the Anthropic Python SDK, only the `Anthropic` client comes from `anthropic`. The other names belong to OpenTelemetry and are spread across three modules:

```python
from anthropic import Anthropic
from opentelemetry import trace
from opentelemetry.sdk.trace import TracerProvider
from opentelemetry.sdk.trace.export import ConsoleSpanExporter, SimpleSpanProcessor
```

`opentelemetry` supplies `trace`, which registers the provider through `trace.set_tracer_provider(provider)`. `opentelemetry.sdk.trace` supplies `TracerProvider`, the object that creates spans and passes them to an exporter. Both `ConsoleSpanExporter`, which prints each span, and `SimpleSpanProcessor`, which wraps that exporter when you call `provider.add_span_processor(...)`, live in `opentelemetry.sdk.trace.export`. If your application doesn't use the OpenTelemetry SDK yet, get it with `pip install opentelemetry-sdk`.